**Q: How do I mark the cache breakpoint in a mod's `$.model.complete` call? A teammate's machine throws `takes { model, prompt } (host check)` on my attempt.**

A breakpoint marks where the cached start of the request ends. Pass `prompt` as an array of `{ text }` blocks and add `cache: true` to the last static block. `system` accepts the same array form.

```javascript
const r = await $.model.complete({
  model: 'haiku',
  prompt: [{ text: RULES, cache: true }, { text: e.args }],
})
```

`RULES` is your own static string, and `e.args` is the command text that changes per call. Claude Code sends the marked block with the Claude API's `cache_control` field.

The error points to an older Claude Code. Arrays of blocks require v2.1.292 or later. Earlier versions reject an array in `prompt` with an error ending in that text, and they leave an array in `system` out of the request.